The non-streaming `create()` method of the Claude API Rust SDK has a ceiling tied to its timeout. With the default timeout in place, a `max_tokens` value (the output token limit) above 21,333 makes `create()` fail on the client side, before the request is sent. Requests with a larger limit need to be streamed:

```rust
let params = params.max_tokens(64000);
let mut stream = client.messages().create_stream(params).accumulate().await?;
let message = stream.final_message().await?;
```

Here 64000 exceeds the threshold, so the code uses `create_stream()`.